# Two KMS keys, two Anthropic accounts

An organization on Claude Platform can end up with two AWS KMS keys that are easy to confuse. One belongs to the Amazon S3 bucket used for customer-owned storage under Enterprise Frontier Safeguards (EFS, a beta feature). The other is a customer-managed encryption key attached to a workspace. They are separate keys, and Anthropic reaches them from different AWS accounts.

| | EFS bucket key | Workspace customer-managed key |
| --- | --- | --- |
| Where it sits | Default encryption key of the bucket | Attached to a workspace |
| Anthropic account involved | `804820989669` | `915198916910` |

As the bucket's default key, the first one encrypts whatever Anthropic writes into the bucket. The EFS setup file (CloudFormation or Terraform) creates it as a single-region key with rotation on, in the same AWS account and region as the bucket. Your account administers it, and its key policy mentions neither Anthropic nor the IAM roles. Anthropic instead assumes IAM roles that you create, from `804820989669`, and uses Amazon S3 and AWS KMS as those roles.

The account numbers matter when your AWS organization has a resource control policy (RCP) aimed at outside principals. If it denies AWS STS actions to them, AWS turns down Anthropic's assume-role requests no matter what the roles' trust policies allow, so `804820989669` needs an exception. That exception covers the storage account only. When a workspace also uses a customer-managed key in AWS KMS and the deny statement includes KMS actions, `915198916910` has to be added as well.